`CHANGELOG.md` in the new release's archive lists extra work needed to go back from each release of self-hosted Claude Managed Agents. Add that work to the preparation steps that both rollback methods share, whether you redeploy the old release or restore a database backup. The same archive's documentation gives rollback steps for each setting that you've added since the upgrade. Keep a record of everything that you undo.